`data_request:write:admin` is the Zoom Account classic OAuth scope that "Allows creation and modification of data requests", as listed in the partner-built Zoom plugin's scopes reference in `anthropics/knowledge-work-plugins`. This app permission has five associated APIs. Three are shared with `data_request:read:admin`: getting the download link for a data access request file, listing data request history, and listing downloadable files for an export data request. The two additions are Create data (export/deletion) request and Cancel data deletion request.